**Worked example: a close read of sampled tasks**

Suppose a user asks Claude to audit an eval of 800 tasks with the eval-audit-and-sweep skill from Anthropic's anthropics/cwc-workshops repository. This example follows Tier 2 of the skill's task audit, the close read of a sample.

*Drawing the sample.* The tier calls for roughly twenty to fifty tasks. These tasks carry difficulty labels, so Claude draws thirty, stratified across those labels; without category or difficulty labels the draw would be uniformly random. The per-task checks run on these thirty, not on all 800. Claude also suggests that the user read a handful personally, as human eyes catch things a checklist misses.

*Success criteria.* One sampled task says "write a good summary." The skill's test asks whether two independent domain experts, shown the same model output, would agree on pass or fail. Here they could reasonably differ, so the score would reflect grader opinion as much as model capability, and Claude flags it. A second task never states the filename that the output must have, which makes it under-specified. A third spells out every step and leaves the model nothing to decide, which makes it over-specified.

*Ground truth.* Claude re-derives the expected answers for about ten tasks independently. Wrong labels cap measurable accuracy for reasons unrelated to the model, and the skill warns that public benchmarks routinely include a non-trivial share of wrong or arguable ones.

*Leakage.* Finally, Claude looks for the expected answer, or a near-paraphrase, in the prompt, few-shot examples, system message, tool descriptions and files the agent can read. The few-shot examples deserve particular attention, since leakage is especially common when they were copy-pasted from the golden set.